Report-pack, a skill in Anthropic's Small Business plugin, treats scheduled runs as hands-off for the owner. A scheduled run is one that happens on the cadence the owner agreed to, such as every Monday morning. On such a run, Claude is told not to ask the owner anything. The skill gives its reasoning in one sentence: "Scheduled means it arrives without the owner in the loop."